Amara runs a small online bookshop and maintains its site with Claude Code. She wants one check on shell commands, another on file edits, and a third for the moment Claude decides it is finished. She wonders how to tell a rule which moment to watch.

The hookify plugin, in Anthropic's claude-plugins-official repository on GitHub, handles this with the `event` field in each rule file's frontmatter. It accepts five event types:

- `bash` matches Bash tool commands.
- `file` matches the Edit, Write and MultiEdit tools.
- `stop` matches when the agent wants to stop, and is used for completion checks.
- `prompt` matches when the user submits prompts.
- `all` matches all events.

Amara's shell rule therefore carries `event: bash`, her editing rule carries `event: file`, and her end-of-work check carries `event: stop`.